# How to play and convert a raw Zoom video capture

These steps follow the `zoom-meeting-sdk-windows` skill, part of the partner-built Zoom plugin in the anthropics/knowledge-work-plugins repository. The skill covers the Zoom Meeting SDK for Windows, a native C++ SDK that embeds Zoom meetings in desktop applications and headless bots.

**1. Know the format before opening the file.** Raw YUV video and raw PCM audio captured with the SDK have no headers. Nothing at the start of the file describes its layout, so ffplay (for playback) and ffmpeg (for conversion) must be told the format explicitly on the command line.

**2. Describe the video with three flags.**

| Flag | Meaning |
|---|---|
| `-video_size WxH` | Frame dimensions, for example 1280x720 |
| `-pixel_format yuv420p` | I420/YUV420 planar format |
| `-f rawvideo` | Raw video input with no container |

**3. Play the capture.** The skill's command uses 1280x720 as its example frame size and `output.yuv` as the file:

```cmd
ffplay -video_size 1280x720 -pixel_format yuv420p -f rawvideo output.yuv
```

**4. Convert it to MP4.** The same three flags come first. The file is then named with `-i`, and `-c:v libx264 output.mp4` finishes the command:

```cmd
ffmpeg -video_size 1280x720 -pixel_format yuv420p -f rawvideo -i output.yuv -c:v libx264 output.mp4
```

In both commands, 1280x720 is only an example. The value given to `-video_size` is the width and height of the captured frames, written in the `WxH` form.